**Decision Guide: Which OneSignal MCP Server Tools Match a Troubleshooting Question**

The OneSignal MCP server connects AI agents to OneSignal's customer engagement platform. Its Claude marketplace listing states that agents can troubleshoot delivery and engagement issues, answer product and campaign questions, and generate insights. The listing gives tool names without individual descriptions, so this guide matches topics to tools by name.

**If the question concerns sending volume or warm-up,** the matching names are `check_send_volume` and `get_active_warm_up_schedules`.

**If it concerns email,** look at `get_email_domains` and `get_email_reputation`.

**If it concerns provider metrics,** the server lists a pair: `get_provider_metrics` and `get_provider_metrics_timeseries`.

**If it concerns an app or its channels,** start from `list_apps` and `get_app_channel_availability`.

**If it concerns a campaign's messages, templates, or segments,** the candidates are `list_messages`, `get_template`, `list_segments`, and `get_segment`. The same group includes `create_segment` and `create_template` for cases where something new has to be made.

**If it concerns custom events,** the server provides `get_custom_events`, along with its counterpart `create_custom_events`.

**If the answer is needed as a CSV export,** two tools carry that format in their names: `export_audience_activity_csv` and `export_subscriptions_csv`.

A single question can touch several branches. An email delivery problem, for instance, relates by name to the two email tools, the two provider metrics tools, and `check_send_volume`, while a question about engagement with a campaign relates to `list_messages`, the segment tools, and `export_audience_activity_csv`.